**Hi! I stopped our Docker Compose stack for self-hosted Claude Managed Agents over the weekend. The repos my agents cloned are gone now, right?**

They're still on the machine. Under Docker Compose, each session's `/workspace` files sit in a volume on the Docker host, and they stay there until the stack removes that volume. A stopped stack removes no volumes, so stopping it leaves every volume in place.

Keep in mind who can see them in the meantime. Everyone in the host's `docker` group can read those files, and that includes clones of private repositories. It's worth looking at that group's membership on the host.